The moment a refresh request is sent, not the moment its response arrives, is the starting point for stored token expiry times in Linked billing, part of the Claude Platform OAuth beta. Record that time first, for example as `issued_at = int(time.time())` in Python. The access token's expiry then uses the response field `expires_in`, and the refresh token's expiry uses `refresh_token_expires_in`:

```python
tokens = ConnectionTokens(
    refresh_token=body["refresh_token"],
    access_token=body["access_token"],
    expires_at=issued_at + body["expires_in"],
    refresh_expires_at=issued_at + body["refresh_token_expires_in"],
)
```